**Alternating turns in the Claude API's `messages` parameter**

The `messages` parameter of a Claude API request, including a request to `POST /v1/messages/count_tokens`, lists prior conversational turns under the roles `user` and `assistant`. Anthropic trains its Claude models to operate on turns that alternate between these two roles. When a request contains consecutive turns with the same role, whether `user` or `assistant`, they are combined into a single turn.